`status` and `product_surface` are the two Compliance API remote session fields whose sets of values can grow. A handler should pass an unrecognized value in either field through instead of failing on it, and should ignore any field it does not expect. Handled that way, an integration with the remote session endpoints, which are available only to Claude Enterprise organizations, continues working when new statuses and product surfaces ship.